**Marking an email body as outside content for Claude**

Before an email body goes back to Claude through a tool, the application's code should add to the result that this is the body of an email from an outside sender. Tickets, fetched pages and other third-party text call for an equivalent note. Saying where third-party text came from is one of the practices for handling async tool output safely on Claude Platform. It makes injected text less risky, yet some risk remains afterward.